Claude for Manufacturing, a plugin in Anthropic's claude-plugins-official GitHub repository, keeps two live dashboards for each plant site: an Operations dashboard and a Quality dashboard. Each one is a page published to the Claude artifact store. On every later run the plugin's skills update that same page in place, so the user is not handed a fresh page to save over the previous one. The shared file `live-dashboard.md` sets out the rules for both dashboards.